**We run the same product across several clouds. Is there a model family that works for customer-facing Enterprise Frontier Safeguards wherever we deploy?**

Look at Fable. Claude Fable 5.2, Claude Fable 5.1 and Claude Fable 5 are named as supported on the Claude API, on Amazon Bedrock (bedrock-runtime), and on both Claude Models on Google Cloud offerings, Anthropic managed and Google managed. Claude Platform on AWS doesn't name individual models; its support reads "All models".

On every one of these platforms, Enterprise Frontier Safeguards (EFS) for customer traffic is a beta on the Messages API. EFS keeps your eligible customers' safety data in a bucket held by you or by them. Setup differs by platform, and your company needs Anthropic's approval before it can offer EFS.